Two labels confused a research assistant at a company on the Claude Enterprise plan. On Monday her citation-cleanup skill said **In review** right after upload. On Tuesday a different skill said **Not reviewed**. They sounded alike, and she couldn't use either skill at that moment.

Both labels come from skill and plugin security scanning, which checks each new version for signs of misuse, but they mean different things. **In review** means the scan is still running. The skill can't be used yet, and scans usually take 1–2 minutes, so a short wait is the answer.

**Not reviewed** means the scan couldn't finish. A banner says the scan didn't complete, and the skill can't be used. If that banner has a **Retry** button, she can select it to scan again. The skill becomes usable when a scan passes or ends in a warning.